**Scope and cost of compaction**

Compaction, the strategy of summarizing a long conversation and restarting from the summary, covers every kind of context growth in an agent built on Claude. It addresses the agent's own reasoning text, the back-and-forth with the user, and the decisions made over the course of a session, so it is not limited to tool results. The price is inference, because the summarizer model has to run to produce the summary.